A freelance science writer spends her mornings hunting for background material and wants her assistant to look things up online, pull the text out of the pages it finds, and show where each claim came from. She asks a colleague whether anything ready-made exists for Claude that handles this kind of work.

Her colleague points her to You.com Agent Skills, a plugin listed in the Claude plugin marketplace on claude.com. According to its listing, the plugin provides You.com agent skills for three jobs: web search, research with citations, and content extraction. Those match her routine closely. Search finds the material, content extraction gets the text from a page, and research with citations ties findings to their references. To get it, she opens the listing at claude.com/marketplace/plugins/youdotcom-agent-skills, which has an install option and a link to view the plugin's source.